**Loading agent skills from GitHub**

Skills kept in a GitHub repository can reach a Claude Managed Agents agent through a repository mount. As the session starts, it finds them automatically, and the agent can use them for the duration of that session. For discovery to work, the session has to mount the repository, and the skills have to sit in its root `.claude/skills` directory.